The whole 900-line device log is still read on every call after `diagnostics` becomes a tool in the support-desk example of Anthropic's single-agent-loop-kit, and the call adds latency because it is a nested model loop. What comes back remains a summary, which loses detail. A separate prompt, owner and set of evals also stay attached to the subagent. These limits, to be looked at again at a point such as the next model upgrade, are recorded in the plan of the kit's as-tool example run from 2026-10-09.